**Q: A colleague handed me an MCP server config for our Claude Agent SDK project, and I have no idea what tools it offers. How do I find out?**

There are three ways. You can read the server's own documentation, or you can ask Claude to list the tools available from that server. The programmatic option is to inspect the `tools` array in the init message, which is the `system` message with subtype `init`.

In that array, MCP tools are the names that start with `mcp__`, in the form `mcp__<server-name>__<tool-name>`. Those full names are what you put in `allowedTools`.

The array covers servers that had connected when the message was emitted, plus servers with a cached tool list. Tools from any other unconnected server won't appear.